Before her team adopts an AI tool, a general counsel lists three worries: citations nobody has checked, privilege lost through carelessness, and a document going out before anyone approves it.

The README of the `employment-legal` plugin, the Employment Counsel Plugin in Anthropic's anthropics/claude-for-legal repository, describes a guardrail for each worry.

First, citations are tagged by source, so the reviewing lawyer can tell which ones came from a research tool and which ones need checking. Second, privilege markers are applied conservatively so that, in the README's words, "nothing waives by accident." Third, consequential actions are gated behind explicit confirmation. The README names these actions as filing, sending and executing.

In practice, her lawyers read the tags to decide what to verify, and they must confirm explicitly before any of those three actions goes ahead. Each output remains a draft for attorney review.